With a pile of user interviews, a feature to define and leadership asking for an update, the person who owns a fitness app's roadmap is short of hours. Her material is scattered across Linear, Figma, Amplitude and Fireflies, and she wonders whether Claude can work with those tools.

The product-management plugin in Anthropic's anthropics/knowledge-work-plugins repository writes specs, plans roadmaps, synthesizes user research, keeps stakeholders updated and tracks the competitive landscape. Its connectors, the links from Claude to external tools over MCP servers, are Slack, Linear, Asana, Monday, ClickUp, Jira, Notion, Figma, Amplitude, Pendo, Intercom and Fireflies. All four of her tools appear there.

She installs the plugin in Claude Cowork from claude.com/plugins, and it is also compatible with Claude Code. For the feature definition she can trigger the slash command `/product-management:write-spec`.